Halfway through a long refactoring session on Vertex, Mei wonders where Claude Code's auto mode checks are happening. A teammate may have changed her shell settings, and she would rather not search through them to find out.

The `/status` command answers this directly. Claude Code 2.1.278 (September 19, 2026) added a row labeled `Auto mode server`, which shows whether the current session's auto mode classifier runs on the server. Mei types this in her session and reads that row:

```text
/status
```

The answer has billing consequences. The same release made the server-side classifier, which does not charge for classifier overhead, the default for Claude API and Enterprise users and on Bedrock, Vertex, Foundry and gateways. On the last four, `CLAUDE_CODE_AUTO_MODE_SERVER=0` opted out, so that is the variable her teammate might have set.